**How should `email_verified` affect linking to an existing account?**

*With Sign in with Claude, a new `sub` arrived and the email matches an account we already have. I'm branching on `email_verified == false`, but that branch never runs.*

It never will, because this ID token claim is either `true` or missing entirely. Branch on those two cases:

* **`true`:** Use the matching account. The user needn't log in to it.
* **Absent:** Make the user log in to that account once to prove they own it. Do this even when the browser already has a session for it. If they log in to some other account, don't link that one.

Once the account is settled, store the `sub` (the person's identifier for your app) on it and start your own session. Signing in with Claude is a Beta Service.